**Q: Last I heard, Claude Managed Agents only existed in preview form. Still true? We have older integration code lying around.**

That information is out of date. Claude Managed Agents has a GA (generally available) version.

Your older code isn't a dead end either. Migration paths to GA managed agents exist from two kinds of starting point: earlier APIs and preview shapes. Begin by working out which of the two your integration was written against, then follow the migration path for that case. Treat the GA version as the target, and check old request and response shapes against it instead of assuming that preview-era code matches.